# Troubleshooting: a streaming or tool feature is missing from the Anthropic TypeScript SDK

When a streaming event, usage field or server tool seems absent from the Anthropic TypeScript SDK, compare the installed version with the release that added the feature.

**No estimated token counts in thinking deltas.** Estimated tokens in thinking block deltas come from the thinking-token-count beta and apply when streaming. SDK support arrived in 0.98.0 (2026-05-21).

**`usage.output_tokens_details` is not available.** Version 0.100.0 (2026-05-28) added this field, along with mid-conversation system blocks.

**The client does not handle `system.message` streaming events.** Client support for these events was added in 0.106.0 (2026-06-24). A project that upgraded only as far as 0.100.0 has system blocks in the middle of a conversation but predates this event support.

**`code_execution_20260120` is not recognized.** That code execution tool was added in 0.105.0 (2026-06-18). The same release changed the stream code to parse partial tool JSON input lazily.

**The 20260318 web fetch tool is missing.** It arrived two releases after the code execution tool, in 0.107.0 (2026-06-29).

**Cache diagnostics cannot be found.** The feature entered the SDK as a beta in 0.96.0 (2026-05-13). Version 0.129.0 (2026-09-28) later made it generally available, with `diagnostics` on `Message` and `MessageCreateParams`.

**Claude Managed Agents deltas do not stream.** Two releases are involved. Event delta streaming for Managed Agents came in 0.109.0 (2026-06-30), and threads delta streaming came in 0.113.0 (2026-07-22).